**Q: My lead scoped the preserved-thinking migration to `build_request()` only. That feels narrow. Is it?**

It usually is. On Claude models with preserved thinking, the API checks replayed `thinking` blocks against three parts of the request: the `system` prompt, the `tools` array and the `messages` array. Any code that builds or touches one of them between two requests of the same conversation belongs in scope. Besides the request builder, that covers:

- compaction or truncation
- reminder or context injection
- media handling
- plugin or MCP connection
- sub-agent transcripts
- model switching
- persistence and resume, process restarts and deploys

An MCP server connecting mid-conversation, for example, can grow the tool list without `build_request()` changing at all, and thinking blocks already in the history then stop matching.